**Enabling SharedArrayBuffer on Nginx or Express.js for Zoom video**

To turn on SharedArrayBuffer, which Zoom Web SDKs need for sending 720p video, the server has to return two response headers. Nginx sets them with `add_header` directives, and Express.js sets them with `res.setHeader` in middleware. One header is `Cross-Origin-Embedder-Policy: require-corp` and the other is `Cross-Origin-Opener-Policy: same-origin`. The HD Video Resolution guide of the partner-built Zoom plugin, in Anthropic's knowledge-work-plugins repository, calls them Cross-Origin Isolation headers.

```nginx
add_header Cross-Origin-Opener-Policy same-origin;
add_header Cross-Origin-Embedder-Policy require-corp;
```

```javascript
res.setHeader('Cross-Origin-Opener-Policy', 'same-origin');
res.setHeader('Cross-Origin-Embedder-Policy', 'require-corp');
```